# Decision guide: choosing a connector administration method in the Anthropic Go SDK

Connector administration in the Anthropic Go SDK is spread over three beta resources under `client.Beta.Organization`: `Connectors`, `ConnectorRequests` and `ConnectorRequestBlocks`. The goal determines which one to call.

**You want the RBAC roles for a connector.** Use `Connectors.RBACRoles.List(ctx, connectorID, params)` with `anthropic.BetaOrganizationConnectorRBACRoleListParams`. The endpoint is GET /v1/organizations/connectors/{connector_id}/rbac_roles, and the result is `*pagination.PageCursor[anthropic.BetaConnectorRBACRole]`.

**You want to know who is behind a connector request.** Use `ConnectorRequests.Requesters.List(ctx, directoryConnectorID, params)` with `anthropic.BetaOrganizationConnectorRequestRequesterListParams`. It reads GET /v1/organizations/connector_requests/{directory_connector_id}/requesters into a `*pagination.PageCursor[anthropic.BetaConnectorRequestRequester]`.

**You want to grant a request.** `ConnectorRequests.Approve` takes the `directoryConnectorID` and `anthropic.BetaOrganizationConnectorRequestApproveParams`, and posts to /v1/organizations/connector_requests/{directory_connector_id}/approve.

**You want to refuse a request.** `ConnectorRequests.Deny` takes the `directoryConnectorID` and `anthropic.BetaOrganizationConnectorRequestDenyParams`, and posts to /v1/organizations/connector_requests/{directory_connector_id}/deny. Like `Approve`, it returns `*anthropic.BetaConnectorRequest`.

**You want to put a connector request block in place.** Blocks are a resource separate from requests. Call `ConnectorRequestBlocks.Set` with the `directoryConnectorID` and `anthropic.BetaOrganizationConnectorRequestBlockSetParams`. It posts to /v1/organizations/connector_request_blocks/{directory_connector_id} and returns `*anthropic.BetaConnectorRequestBlock`. `Set` is the method to use because the resource has no `New` and no `Update`.

**You want to lift a block.** `ConnectorRequestBlocks.Delete` takes the `directoryConnectorID` and `anthropic.BetaOrganizationConnectorRequestBlockDeleteParams`, sends DELETE to /v1/organizations/connector_request_blocks/{directory_connector_id}, and returns `*anthropic.BetaDeletedConnectorRequestBlock`.

Of these six methods, only the role listing takes `connectorID`. The other five take `directoryConnectorID`.